A freelance developer has been asked by a small design studio to make a helper that lives in their Zoom chat, and she wants the smallest working starting point rather than a full reference manual. The Zoom plugin, kept in the partner-built folder of Anthropic's knowledge-work-plugins GitHub repository, has one. The plugin is a Claude plugin for planning, building and debugging Zoom integrations, and under its rivet-sdk skill it includes an example titled "Getting Started Pattern (Single Module)". That example shows a minimal Zoom Rivet bootstrap for Team Chat with OAuth installation support. It creates a `TeamChatClient` from `@zoom/rivet/teamchat`, registers one event handler and starts a server. She can find it at `partner-built/zoom-plugin/skills/rivet-sdk/examples/getting-started-pattern.md`.